**Memo to a teammate who wants to trim our Agent Skill**

You suggested deleting most of the reference files from our custom Agent Skill to save context tokens. The deletion wouldn't save any.

Agent Skills load by progressive disclosure, which means content reaches Claude's context window in stages. The Skill's metadata arrives at startup, its `SKILL.md` instructions arrive when a request triggers the Skill, and bundled files arrive as the task needs them. The effect, on supported models such as `claude-sonnet-5-5`, is that only relevant content occupies the window at a given time.

The files you flagged are resources: database schemas, API documentation, templates and examples. That content type exists for factual lookup, and each file loads into context only when Claude reads it. An unread file costs zero tokens, so there is no practical limit on what we bundle. Comprehensive API documentation, large datasets, extensive examples and dozens of reference files can all stay. If a task needs the sales schema and nothing more, Claude loads that single file while the others remain on the filesystem.

If the directory feels cluttered, we can reorganize it, since Skills come in several shapes:

- `skills/nda-review/` consists of `SKILL.md` alone.
- `skills/bigquery/` places `datasources.md` and `rules.md` beside `SKILL.md`.
- `skills/pdf/` combines `forms.md` and `reference.md` with the script `extract_fields.py`.
- `skills/docx/` keeps `spec.md` and `editing.md` in an `ooxml/` subdirectory.

Executable files can also go into a `scripts/` folder. I propose grouping our references into subdirectories the way `skills/docx/ooxml/` does and deleting none of them.